An admin who already knows how much a team uses Claude may still want to learn what people actually do with it and which obstacles they run into. Usage analytics answer the first question. The second is answered by asking users brief in-product questions and reading their aggregated replies in the Admin console, which is the job of Claude's surveys feature. It is available in beta on Enterprise plans, except to organizations that use customer-managed encryption keys (CMEK).